**Q: For `match.methods` on a Claude Tag Bundle Domain, is sending null the same as omitting the field?**

For a block, yes. For an allow, the two differ. A Bundle Domain is a network rule for the sessions that can use a Bundle, created with the Claude API's beta endpoint `POST /v1/organizations/claude_tag/bundles/{bundle_id}/domains`.

Left out, `methods` defaults to `GET`, `HEAD` and `OPTIONS` for an allow and to every method for a block. An explicit null covers every method, including `POST` and `DELETE`, so on an allow it opens much more than the default does. To pick methods one by one, send an array drawn from `GET`, `HEAD`, `POST`, `PUT`, `PATCH`, `DELETE` and `OPTIONS`.

This rule allows every method on one host:

```json
{
  "action": {"type": "allow"},
  "match": {"hosts": ["example.com"], "methods": null}
}
```